`freshness_window` is the `SKILL.md` field in which a community skill author states how long their verification of bundled references is good for, as read by the legal-builder-hub plugin in Anthropic's claude-for-legal repository. It does not have the final say. The user sets freshness thresholds at cold-start, the plugin's first-run interview, and those can be tighter than the author's window. The tighter of the two wins, which makes the author's value "a ceiling, not a floor."